**`/plugin manage`, `/plugin errors` and `/plugin stats` in Claude Code**

These three commands open specific tabs of the plugin panel in an interactive Claude Code terminal session:

```text
/plugin manage
/plugin errors
/plugin stats
```

`/plugin manage` opens **Installed**. `/plugin errors` opens **Errors**, in sessions where `/notifications` is available. `/plugin stats` opens **Stats**, in sessions where `/skill-doctor` is available. In any session lacking the matching command, `/plugin errors` or `/plugin stats` opens the panel on the **Discover** tab instead.